Priya, a systems administrator at a publisher on a Team plan, picked the Claude Desktop extensions that editors may use, yet her choices never show up on the editors' PCs. A colleague had earlier pushed a policy that switched extensions off.

Enterprise policy controls at the user-machine level override Claude Desktop's in-app allowlist. For the allowlist to populate the available registry, neither `isDesktopExtensionEnabled` (extensions) nor `isDesktopExtensionDirectoryEnabled` (extension directory access) may be set to "false". Both keys default to true, so Priya only has to undo the "false" values. On Windows she can set both to 1 machine-wide:

```powershell
Set-ItemProperty -Path "HKLM:\SOFTWARE\Policies\Claude" -Name "isDesktopExtensionEnabled" -Value 1 -Type DWord
Set-ItemProperty -Path "HKLM:\SOFTWARE\Policies\Claude" -Name "isDesktopExtensionDirectoryEnabled" -Value 1 -Type DWord
```

On macOS she would check the same two keys in the configuration profile for `com.anthropic.claudefordesktop`.